Changing the seed between trials can change which tasks an eval runs if the harness uses the seed for task selection. Reading the harness code first reveals whether it does. Where it does, repeats should come from the harness's `--num-trials` option with the seed held constant; otherwise the seed can vary per trial. The wider aim is identical examples and conditions for every configuration tested, achieved with a pinned seed or explicit list of task IDs and one unchanging judge or simulated-user model. This is the approach of `references/sweep.md` in the eval-audit-and-sweep Claude Code skill.